The general counsel of a small sensor company has found emails suggesting that a rival knew about her company's patent before launching a similar product. Her board asks whether that knowledge could raise the amount of money at stake, and she wants the governing authority in front of her.

This issue is willfulness, one of the four matters covered in Step 5 of the patent workflow in the `/claim-chart` skill, which belongs to the litigation-legal plugin in Anthropic's claude-for-legal repository. The skill cites *Halo Elecs., Inc. v. Pulse Elecs., Inc.*, 579 U.S. 93 (2016) for willful infringement and notes that treble damages come under §284. Step 5 runs only in infringement mode (`--patent --infringement`), and its rule is "Flag, don't opine." Claude is told to mark willfulness as an issue, so whether the emails show it remains a judgment for her and the other lawyers on the matter.